A dev container, a custom container, and a virtual machine are three ways to isolate Claude Code. The dev container isolates the full development environment, requires Docker, and takes medium setup effort. A custom container isolates the same scope and also requires Docker, with medium to high effort. A virtual machine isolates a full operating system, needs no Docker, and takes high effort. Your own container or VM places the whole Claude Code process inside the isolation boundary, which restricts file tools, MCP servers, and hooks too.